Partway through a chat, a florist's ordering assistant gains a delivery-scheduling tool once the customer has picked a bouquet. The developer touched neither the instructions nor the chat history, but right at that moment both get processed from scratch.

Render order explains it. A Claude API request is rendered as `tools`, then `system`, then `messages`. Prompt caching matches on the prefix, meaning the prompt's bytes from the beginning up to each `cache_control` breakpoint, and a change invalidates whatever comes after it. Tools are at the very front, so adding, removing or swapping one alters bytes ahead of both the system prompt and the conversation. Breakpoints in either place are invalidated.

Sending the same tool list on every request, with the delivery tool included from the first turn, keeps that front portion identical and leaves the later breakpoints usable.